Each hour a scheduled script from Viktor asks Claude to fix lint warnings, with a cap on turns. On busy days the agent hits the cap and the script dies with a traceback instead of logging that it ran out of turns.

That exception is expected behavior in the Python Agent SDK. When a single-shot `query()` call ends with an error result, for example a turn-limit error, the SDK raises a `ResultError`. The class requires Python Agent SDK 0.2.140 or later and subclasses `ProcessError`, so an `except ProcessError` handler also catches it. In this fragment, `options` is Viktor's `ClaudeAgentOptions` with the turn limit.

```python
try:
    async for message in query(prompt="Fix lint warnings", options=options):
        print(message)
except ResultError as err:
    print(err.subtype, err.terminal_reason)
```

A turn limit appears as the subtype `"error_max_turns"`.